Leo runs a five-person game studio with an unwritten rule: every change takes two people. He wants that rule stored with the code on GitHub instead of living in everyone's memory.

Claude Approvals fits. It is a pull request check in public beta for Team and Enterprise plans as part of Claude Ship, and its policy is a list of rules in `.claude/approvals.yml`. One rule covers Leo's case:

```yaml
# .claude/approvals.yml
version: 1
mode: observe
rules:
  - purpose: "A change takes two people, and Claude doesn't approve."
    paths: ["**"]
    verdict: { claude: comments, seats: 2 }
    advisory: [claude/code_review]
```

This asks for two people on every change, and one of the two can be the author. Because the file starts with `mode: observe`, the **Claude Approvals** check shows what the policy would decide without enforcing it. Reviews and classifier runs that the policy starts are still billed in observe mode.